Two years from today is the default end of an automatic gap-fill rule in TRES Finance, with `startDate` and `endDate` both sent as ISO date strings like `"2026-04-07"`. The rule identifies its asset by passing `asset.key` as `assetId`, and it arrives with a suggested, user-editable name in the form `Auto gap-fill · <asset> · <wallet>`. These settings belong to tres-recon-gaps, the skill in the TRES Finance plugin for Claude Code that calls `createReconciliationGapFillRule`.